Patching a line that fails to bounds-check `len` removes that bug, yet the possibility that an attacker achieves memory corruption through untrusted file parsing remains afterwards. The April 2026 Claude Cookbook vulnerability detection agent, which runs on the Claude Agent SDK, splits its pipeline along this line. The kind of problem a patch removes is called a vulnerability, and the find loop searches for those. The kind that outlasts a patch is called a threat, and threats belong to the threat model, the document that directs the find loop's search and guides how triage scores each finding.